The Claude Cookbook guide "Knowledge graph construction with Claude", published March 23, 2026, scores its entity extraction against two JSON files. `sample_triples.json` is a small hand-labeled gold set covering two articles, and `alias_map.json` maps name variants to the gold names. The Python notebook expects its kernel to start in `capabilities/knowledge_graph/` and reads from `data/`. If that folder is missing, it assumes the repo root and uses `capabilities/knowledge_graph/data`.

```python
import json
from pathlib import Path

data_dir = Path("data")
if not data_dir.exists():
    data_dir = Path("capabilities/knowledge_graph/data")
with open(data_dir / "sample_triples.json", encoding="utf-8") as f:
    gold = json.load(f)
with open(data_dir / "alias_map.json", encoding="utf-8") as f:
    ALIASES = json.load(f)
```